**A classic project's `claude_proj_` ID**

The `claude_proj_` ID is what project tag requests in the beta Admin API for Claude Enterprise need for a classic claude.ai project, the kind that bundles chats. An example is `claude_proj_01KGp4eZNug9ri4kE35RSppq`. It differs from the ID shown in the project's claude.ai URL, which is the wrong one to send. The Analytics API, the Compliance API and a CSV export in claude.ai can each supply the right ID.